While writing a dashboard that lists her lab's research agents, Sofía notices that the AWS role on an agent record is allowed to be empty. She wonders whether she can create a role-free agent for quick experiments.

She cannot. In Claude Managed Agents on Amazon Bedrock (a beta API), the returned agent object's `execution_identity` is the IAM role that a session can take when its create-session request names none. It is null only for an agent that was stored with no role, and no request can create such an agent. Amazon Bedrock answers a `POST /anthropic/v1/agents` request that names no role, or an empty one, with a 400 error. Her dashboard can tolerate null when parsing, but every agent that she creates will return an object with `"type": "aws_role"` and a `role_arn`.